Long-running work is covered in five of Anthropic's model-specific prompting guides, under three labels. "Finishing long tasks" is listed for Claude Fable 5.2 and Claude Fable 5.1, whose guides also serve Claude Mythos 5.2 and Claude Mythos 5.1. "Research and long agent tasks" is listed for Claude Sonnet 5.6 and Claude Opus 5.6. "Early stopping in long agent prompts" is listed for Claude Haiku 5.5, as one of its differences from Claude Haiku 4.5.